Work can be checked by Claude Code while it is still pending. For a Terraform plan you haven't applied, put its output in the prompt first and follow with `here is my Terraform plan output. what is this going to do, and is anything here going to cause problems?`. For edits not yet committed, `review my uncommitted changes and flag anything that looks risky before I commit` asks for the risky parts. The prompt library names these "Review infrastructure changes before applying" and "Review your changes before you commit".